**How to tune /code-review with /eval-builder in Claude Code**

This procedure tests the /code-review command in Claude Code against bugs from your repository's history and then checks whether a new review rule improves the result. Before starting, note that /eval-builder is in beta and is available to eligible Claude subscriptions.

1. **Start at the repository root.** Run the command from the top-level directory of your repository:

```
/eval-builder
```

2. **Build the test set.** The command helps you gather old pull requests, specifically ones that introduced a bug you went on to fix later.

3. **Let the eval run.** The eval is the pass in which /eval-builder runs /code-review over each pull request in the test set. Each pull request is reviewed as it stood when it was merged.

4. **Read the report.** It tells you which of the bugs /code-review would have caught, and therefore which ones it missed.

5. **Write a rule for the misses.** Add a rule to REVIEW.md that addresses the bugs /code-review did not catch.

6. **Rerun the eval.** A second run shows whether the rule you added helped.

Plan for usage as you go. Building the test set in step 2 counts toward your usage, and so does running evals, which includes the first run in step 3 and any rerun in step 6.